Academic standards from all 50 states, high-quality curricula mapped to them, and teaching skills built on learning science are among the premium Claude capabilities that Anthropic opened to educators at no charge in July 2026. Access was for U.S. K-12 educators who had been verified. The product that brought them these capabilities is Claude for Teachers.